Before launch, a solo developer of a recipe-scaling app for bakeries wants one working Python call in which the bakery covers the cost. A second Claude organization stands in as a pretend bakery and has already approved the app.

Linked billing on Claude Platform (beta) bills a linked customer through the Python SDK's beta Messages method. The client runs as the app's operator service account, `user_profile_id` names the profile that holds the customer's connection, `billing_policy` picks the payer, and `betas` supplies the required beta header:

```python
client = anthropic.Anthropic()

message = client.beta.messages.create(
    model="claude-opus-5-6",
    max_tokens=1024,
    messages=[{"role": "user", "content": "Scale this brioche recipe to 40 loaves"}],
    betas=["user-profiles-billing-2026-10-01"],
    user_profile_id="uprof_01HV9Z",
    billing_policy={"type": "billing_policy", "bill_to": "user_profile"},
)

for block in message.content:
    if block.type == "text":
        print(block.text)
```

The pretend bakery isn't a sandbox. A test customer pays real money for these requests, as any customer would.